**`vault_ids`: the link between vault and session**

`vault_ids` ties a vault to a session in Claude Managed Agents, which is in beta. The vault on one side of that link stores credentials that Anthropic manages for the developer: MCP credentials (OAuth with auto-refresh, or static bearer tokens) and `environment_variable` credentials. Vaults are created and edited under `/v1/vaults`, while attaching one to a session is the job of `vault_ids`.